Where should a persona's role and personality be written so that Claude stays in character? They need a place that gives later responses a strong, consistent base to build on. For role-based applications on Claude Platform, that place is the system prompt. A developer describes there what role Claude holds and what personality it shows, and consistent responses follow from that definition. It is one of two techniques for holding a character steady, the other being preparation for possible scenarios.